The secret of an Enterprise Admin API key is the string that a program sends to authenticate when it manages a Claude Enterprise organization. For a key created in claude.ai, it begins with `sk-ant-api01-`. claude.ai displays the complete value one time only, in the last step of creating the key, so copy it right then and save it in your secrets manager.